**Worked Example: Following a Dataset Through `run_eval`**

This example traces the Python eval pipeline from the Claude Academy course "Building with the Claude API". Suppose `dataset.json` holds three test cases, and the first has the task "What's 2+2?".

The run begins by opening the file, parsing it, and passing the dataset to `run_eval`:

```python
import json

with open("dataset.json", "r") as f:
    dataset = json.load(f)

results = run_eval(dataset)
```

`run_eval` is the coordinator. It starts with an empty list, calls `run_test_case` (the function that runs and grades one case) for each entry, and collects what comes back:

```python
def run_eval(dataset):
    results = []
    for test_case in dataset:
        result = run_test_case(test_case)
        results.append(result)
    return results
```

Consider the first pass through the loop. The question "What's 2+2?" is merged with the prompt template, the merged prompt is sent to Claude, and Claude's reply moves on to grading, the stage that evaluates the output and produces a score. The second and third cases take the same route.

Three test cases produce three result objects, which can be viewed with:

```python
print(json.dumps(results, indent=2))
```

For the first case, `test_case` shows the original entry with its question, `output` shows Claude's complete response (for instance "2 + 2 = 4"), and `score` shows the evaluation score. In this early version of the pipeline the score is hardcoded to 10 for every case, because grading logic has not been written yet.